`pagination.PageCursor` and `pagination.ReportPageCursor` are the two page types returned by beta organization analytics methods in the Anthropic Go SDK (anthropic-sdk-go). Under `client.Beta.Organization.Analytics`, the `List` methods of Summaries, Users, Apps.Chat.Projects, Projects, Connectors, Plugins, Skills and Artifacts return `*pagination.PageCursor[...]`. Those of Usage, Cost, UsageReport, UserUsageReport and CostReport return `*pagination.ReportPageCursor[...]`.

```go
client.Beta.Organization.Analytics.Users.List(ctx context.Context, query anthropic.BetaOrganizationAnalyticsUserListParams) (*pagination.PageCursor[anthropic.BetaAnalyticsUserActivity], error)
client.Beta.Organization.Analytics.Usage.List(ctx context.Context, params anthropic.BetaOrganizationAnalyticsUsageListParams) (*pagination.ReportPageCursor[anthropic.BetaAnalyticsUsageItem], error)
```